# The location rule for Compliance API sessions, and where it bends

One rule sorts most sessions in the Compliance API, which offers session transcripts to Claude Enterprise organizations. Work on a user's machine comes back from `/v1/compliance/apps/sessions/local`, and work in Anthropic-managed cloud environments comes back from `/v1/compliance/apps/sessions/remote`. Each family is read-only, and a `product_surface` value in responses identifies the product. Three cases depart from what the rule suggests.

First, an add-in in a web app still produces a local session. Claude for Microsoft 365 reports `office_agents/excel`, `office_agents/powerpoint`, `office_agents/word`, or `office_agents/outlook` through the local endpoints, whether the host is a desktop app or a web app. The add-ins for Google Docs, Google Sheets, and Google Slides (beta coverage) are local too, as `office_agents/google_docs`, `office_agents/google_sheets`, and `office_agents/google_slides`.

Second, the remote family reaches beyond Anthropic-managed environments. A Claude Tag session started in Slack is returned as `claude_tag` even when a self-hosted runner pool executes it. Sessions in the new projects experience, meaning a project's conversation and its threads, are returned as `claude_projects` regardless of where they run. Coverage of both products is in beta.

Third, running in the cloud does not make a session remote. Claude Code cloud sessions, including Claude Code cloud scheduled tasks, use cloud infrastructure rather than the user's machine, and the session endpoints do not return them. The exception is a cloud session that belongs to a project in the new projects experience. The remote family draws on four sources only: Cowork, Claude Tag, Claude Duet, and the new projects experience.